Diego has used Claude Code in his terminal for months, and his saved procedures for tidying changelogs simply get picked up there. Now he is moving the workflow into a script built on the Claude Agent SDK and assumes he must find a switch to turn those procedures on.

With default options he doesn't. The procedures are Agent Skills, and when the `skills` option on `query()` is omitted, the SDK enables discovered skills and makes the Skill tool available, matching Claude Code CLI behavior. The default options also load the user and project setting sources, so skills in `~/.claude/skills/` and his project's `.claude/skills/` are found. Diego can set `skills` when he wants explicit control: `"all"` for every discovered skill, a list of names for only those, or `[]` for none.